# A comic-lettering tool that takes the key as a command-line flag

Freelance artists run a Rust command-line tool that asks Claude to tighten speech-bubble dialogue. Each artist types their own Claude API key after a flag, so the program holds the key as a value at run time. The developer's stopgap is a wrapper shell script that exports it before launch.

The Anthropic Rust SDK, currently in beta, lets the client be configured in code, so the wrapper can go. Start from `ClientBuilder::from_env()`, set the key with `.api_key(...)`, and finish with `.build()?`:

```rust
let client = ClientBuilder::from_env()
    .api_key("my-anthropic-api-key")
    .build()?;
```

The tool passes the artist's key where the placeholder string stands. `ClientBuilder` has two other methods worth knowing: `.base_url(...)` points the client at another address such as `"https://gateway.example.com"`, and `.credentials(...)` accepts an async function that fetches an access token.